Silver has become more expensive for a jeweler who sells rings on Etsy, and she is thinking of charging more. Her fear is that some buyers will leave, and she doesn't know how many orders she could lose before the higher price stops paying off.

That trade-off is what price-change-check covers. It is one of the skills in Sale & Profit Check for Etsy, a plugin listed in the Claude marketplace. The skill checks what raising or lowering an Etsy price does to profit per sale, and it shows how many fewer sales would still earn the same. For the jeweler, the first figure says what each ring brings in at the new price, and the second says how far sales could drop with her earnings unchanged. It is meant for sellers asking whether to raise prices or what a price increase brings.